**Designing alerts for our Claude message threads integration. Which thread error codes can my exception handler actually expect to see when we use the SDK thread helper?**

Plan for two: `thread_fingerprint_mismatch` and `thread_unsupported_request`. The helper passes both through to your code. A fingerprint mismatch happens, for example, when a continue request adds or drops `fallbacks`, which returns a 400.

Three other codes are handled inside the helper when a continue request (one that sends only new messages) returns them: `thread_not_found`, `thread_already_continued`, and `thread_continue_in_flight`. For those, the helper replays the entire conversation once in a new create request. One option changes the first group: a helper created with `continue_unthreaded` as its unsupported-request behavior carries on without `thread` after `thread_unsupported_request`. Message threads are in beta.